`Anthropic::FilePart` is the wrapper class of the Anthropic Ruby SDK for whatever goes into the `file:` argument of `client.files.upload`, the Claude Files API upload method. Its first argument takes one of two forms: a `Pathname` that points to a file on disk, or content that the program already holds in memory. Using `client.files` without a beta header requires SDK 1.64.0 or later.

```ruby
require "pathname"

# A file on disk
Anthropic::FilePart.new(Pathname("report.pdf"), content_type: "application/pdf")

# Content in memory
Anthropic::FilePart.new(content, filename: "notes.txt", content_type: "text/plain")
```